Where does Terraform get credentials for Claude Managed Agents on Amazon Bedrock? The Anthropic provider signs its requests using AWS credentials, and they must belong to the account set in `aws_account_id` or it stops. One source is the default AWS credential provider chain. The other is a specific AWS profile chosen in the provider block. The Claude API `profile` argument isn't available with `platform = "bedrock"`, and the argument for naming the AWS profile is `aws_profile`.